**`usage.output_tokens_details.thinking_tokens` on `AgentOutput`**

`usage.output_tokens_details.thinking_tokens`, on a completed `AgentOutput` from the `Agent` tool in the TypeScript Agent SDK, counts how many output tokens of the subagent's final API request were thinking tokens. The `output_tokens_details` object requires TypeScript SDK v0.3.228 or later, which bundles Claude Code v2.1.228. Every level of it is optional, so guard the object and the field instead of reading the value directly:

```typescript
// out: AgentOutput with status "completed"
const thinking = out.usage.output_tokens_details?.thinking_tokens ?? 0;
```